**Do I have to start over when the context fills up?**

*My session in the Claude Desktop Code tab has run all day. I've always believed that once context is full, the conversation is dead and you need a fresh one. Should I bail out now?*

There's no need to. When context fills up in a Code tab session, Claude automatically summarizes the conversation and keeps working. That summarizing step is called compaction. If you'd like to free up context space sooner instead of waiting for the automatic summary, trigger it yourself by typing this command:

```
/compact
```